**CloudTrail clues: no sign-in event, or an invalid-token error (Claude Tag)**

CloudTrail usually explains why an AWS request through a Claude Tag role connection was refused. A complete absence of sign-in events means Claude never signed in to AWS. In that case, confirm that the host appears in the connection's **Allowed hosts** and that no allowed domain takes priority. An invalid-token or provider error on the sign-in points elsewhere: usually the URL of the IAM identity provider differs from the issuer, `https://identity.anthropic.com/agents`, which it must match exactly.